`data_residency` and `inference_data_privacy` are nested objects on the example Workspace returned by List Workspaces (`GET /v1/organizations/workspaces`), in the Claude API's beta organization API. The first holds three string values: `allowed_inference_geos`, `default_inference_geo` and `workspace_geo`. The second holds `human_review`, `safeguards_storage` and `transcripts_storage`, each an object with a `type`. The values below are those of the example response.

```json
{
  "data_residency": {
    "allowed_inference_geos": "unrestricted",
    "default_inference_geo": "global",
    "workspace_geo": "us"
  },
  "inference_data_privacy": {
    "human_review": {
      "type": "disabled"
    },
    "safeguards_storage": {
      "type": "internal"
    },
    "transcripts_storage": {
      "type": "internal"
    }
  }
}
```